**Won't the next sync repair a tampered read-only file?**

Question: A custom tool of ours rewrote a file in a `read_only` memory store's directory. I waited well past the 15-second sync interval and it still has the wrong text. Claude Managed Agents, self-hosted.

Answer: A sync alone doesn't revert it. When `bash`, a custom tool or an MCP server served from the sandbox alters a file in a read-only store's directory, the file stays altered until one of two things happens. Either that memory gets a new version in the store, and the worker's next sync overwrites the file with it, or the worker finishes with the session and removes the directory. The store was never affected, because nothing is uploaded from a read-only store. This applies to the beta.